**AWS account exists, SDK is installed. Anything else before I send requests to Claude Platform on AWS?**

Yes, several things. Confirm each of these:

1. The AWS account is active and subscribed to Claude Platform on AWS.
2. The AWS CLI is installed and configured.
3. Outbound web identity federation is enabled on the AWS account. This is a one-time step, and the setting is off by default.
4. You have your workspace ID, which starts with `wrkspc_`.
5. Your IAM principal has `aws-external-anthropic:CreateInference` on the workspace, along with `sts:GetWebIdentityToken` and `sts:TagGetWebIdentityToken`.

Callers who authenticate with an API key also need the `aws-external-anthropic:CallWithBearerToken` action.